Moving a compaction workload from the Claude API to Google Cloud costs one model, Claude Mythos Preview, which is not listed there. Seventeen remain for both the Messages API and Managed Agents: Opus 4.6, 4.7, 4.8, 5, 5.5 and 5.6; Sonnet 4.6, 5, 5.5 and 5.6; Mythos 5, 5.1 and 5.2; Fable 5, 5.1 and 5.2; and Haiku 5.5. Claude Haiku 4.5 joins them for Managed Agents. This beta support applies to Claude Models on Google Cloud (Anthropic managed).